At launch, Claude Desktop on Windows can make an SSH connection before its bootstrap server configuration has loaded, and it can then use the built-in SSH client even though the server's response calls for the OpenSSH client on every host. To have that choice apply during this window, duplicate it in the registry: set `sshTransport` to `system-openssh` there in addition to the bootstrap response.